**Allowed network hosts**, the Claude for Government list of hostnames that tools may reach, also limits the Code tab's preview on Claude Desktop 6.6395.0 or later. The limit takes effect once your agency has saved a list at any level that applies to a member, and an empty saved list counts. From then on, previewed pages load content only from the listed hosts and `localhost`.